The Foundry portal, at https://ai.azure.com/, is where you provision a resource for Claude in Microsoft Foundry. A resource is the container that holds security and billing configuration for your Claude deployments. In the portal, either select an existing resource or create a new one, and make sure it is in an Azure region where the Claude model you want is available. Creating a Foundry project is another route, because doing so creates a resource for you.